**I have the first message-thread call working in the Anthropic Python SDK. What exactly goes in the second `create` call?**

Repeat `model`, `cache_control` and `betas` with the same values, and send `max_tokens`. Leave out `system` and `tools`, send only the new message, and point `thread` at the first response's `id`. Message threads are in beta, so both calls go through `client.beta.messages.create` with the beta name. This example uses `claude-opus-5-6`:

```python
client = anthropic.Anthropic()

first = client.beta.messages.create(
    model="claude-opus-5-6",
    max_tokens=1024,
    cache_control={"type": "ephemeral"},
    system="You are a travel assistant. Be concise.",
    messages=[{"role": "user", "content": "I'm planning a trip to Lisbon."}],
    thread={"type": "create"},
    betas=["message-threads-2026-08-12"],
)

second = client.beta.messages.create(
    model="claude-opus-5-6",
    max_tokens=1024,
    cache_control={"type": "ephemeral"},
    messages=[{"role": "user", "content": "What should I pack for March?"}],
    thread={"type": "continue", "previous_message_id": first.id},
    betas=["message-threads-2026-08-12"],
)
```

The thread keeps the system prompt from the create request, so the second turn still follows it.